Swell charts are pictures, so a surf-forecast assistant replies to most capture requests with an image and a tab report, nothing else. One capture coincides with a jump to another beach's page, and the change is missing from what Claude receives.

The cause is a rendering rule of the browser use tool (`browser_toolset_20260801`). The API turns a `browser_state` block into a Tab Context footer only where it has text to append to. On an image-only `screenshot` result, nothing is rendered or remembered, and the context waits for the next result holding both text and the block. To deliver it immediately, add a short text block next to the image:

```json
{ "type": "text", "text": "Screenshot captured." }
```

One exception: if the block reports a download event, the API adds the download lines as a text block and the footer follows them. A `zoom` result gets no footer either way.